Performance, benchmarks and model/target allocations cannot be obtained from a custodian during a portfolio review in Claude for Financial Advisors. Required minimum distribution (RMD) status is another gap: the custodian reports distributions, but the status has to come from the advisor or a manual source. What a custodian like Schwab does supply is holdings, cost basis and tax lots, account registrations and recent flows. This account of custodian coverage is given in Anthropic's `portfolio-rebalance-review` skill.